Playlists in a music app keep coming out shuffled. A listener asks for five songs in a set order, Claude replies with several track lookups and several add-to-playlist requests, and the app launches all of them at once.

This is parallel tool use on the Claude API: supported models such as `claude-sonnet-5-6` may return multiple `tool_use` blocks in one turn, and the developer decides how to run them. The choice should follow what each tool does. Independent, read-only operations, like the track lookups, are usually safe to run in parallel, which lowers latency. Tools with side effects, shared state or ordering requirements might be better run sequentially. Adding tracks has all three traits, since each call changes the same playlist and position matters.

The app can combine both approaches: concurrent lookups, then additions one at a time. Every call still gets its `tool_result` in the next user message.